**Troubleshooting: a Claude Code WorktreeCreate hook doesn't run, or its path is rejected**

A WorktreeCreate hook builds the isolated working directory for a Claude Code session and returns its path.

**Claude made a worktree, yet the hook stayed silent.** If Claude ran `git worktree add` through Bash, the event doesn't fire. A `PreToolUse` hook with the `Bash` matcher can inspect or block that command.

**A plugin's hook is skipped at launch.** Starting with both `--worktree` and `--tmux` creates the worktree before plugins load, so a hook from a plugin doesn't run. Move the definition into a settings file. On versions before v2.1.300, a plugin's hook was also skipped with `--worktree` alone.

**Worktree creation fails with an error.** The hook either failed or produced no path. This event doesn't follow the standard allow/block model, and returning `continue` or `systemMessage` changes nothing, because both are discarded.

**The session prints a path and exits with code 1.** The final path isn't a directory that Claude Code can enter. When the hook returns a relative path, Claude Code resolves it against the directory the hook ran in and collapses `.` and `..` segments, so compare the path in the error with the place where the hook created the directory.

**The error names one component of the path.** Claude Code refuses absolute paths containing `.` or `..` segments, along with any path that passes through a symlink below the repository root, since a committed symlink could send the worktree outside the repository. Return a normalized path that avoids symlinks inside the repository.